Every nonzero result currently looks the same to Beatrice's release script, so she can't distinguish an unfinished plugin test run from a failed one.

The exit code of `claude plugin eval` (Claude Code v2.1.269 or later) reports how the run ended:

| Exit code | Meaning |
| :- | :- |
| `0` | Every case meets the threshold and nothing else failed the run |
| `1` | A failing case, a load error, an untrusted plugin directory, a run that ended on an API error, or another failure |
| `2` | A partial run |
| `130` | Interrupted |
| `143` | Terminated |

The threshold is the minimum score each case must reach. Beatrice should not read `1` as a low score alone, since several other failures share that code.